**Q: I thought Claude only answered in plain text. Can it show anything visual in the chat?**

Yes. The Claude apps can respond with visual content instead of text, or alongside it, when that is the clearer way to present something. There are three kinds. Data display widgets show real-world data, namely weather and recipes. Custom visuals are built by Claude for your specific question, such as a diagram or an interactive chart. Interactive inputs let Claude ask you structured questions with options you click or tap, so you don't have to type a reply.

Platform matters: the weather and recipe widgets and custom visuals (in beta) work on web and desktop only, and the two widgets need web search enabled.